When Search Analytics query results from Google Search Console arrive in pages, a daily extraction can be planned so that it is reproducible. Such a plan settles how `rowLimit`/`startRow` pagination proceeds, what the request budget is, and where the retry and deduplication boundaries fall. In the Claude marketplace plugin GSC (Search Console) Optimizer - Automations.app, the skill listed for this planning is `gsc-api-bounded-pagination`.